After adding a custom emblem to his survey viewer, Kwame sees the old listing logo in Claude. He spends an hour hunting for a warning message and finds nothing.

There is no message to find. His viewer is an MCP App, an interactive interface in a Claude conversation. When no declared app icon meets Claude's requirements, Claude shows the listing's logo or the connector's icon, and it shows no error.

Kwame has to check the requirements himself. The icon needs an inline `data:` URI in PNG or JPEG format, sized 64 to 128 px and under 10 KB. The connector needs a Verified listing, or it must be a custom connector whose address matches no directory listing. The tool's title and a custom connector's name must leave out Claude's and Anthropic's names. If everything passes and the icon remains absent, his organization may not have access, or the conversation may not offer it.